A QA tester on a Mac relies on Claude Code's computer use feature to operate desktop applications during manual test runs. After moving to version 2.1.329, she sees an action refused, and a slow design tool that she asked Claude to open is abandoned partway through launching.

Both outcomes match changes in Claude Code 2.1.329. The release updated computer use on macOS to newer safety rules, under which some actions are refused and some apps have less access. A refusal or narrower access to an app can therefore come from these rules.

The abandoned launch comes from a time limit. Version 2.1.329 changed computer use on macOS to give up on an app launch that has not finished after 30 seconds.